A skill in Claude's Small Business plugin is a set of instructions for a specific task, and it can be run in two ways. One is to type `/` in the chat bar and pick the skill from the list. The other is to describe the job in plain English and let Claude pick the skill that fits. Whichever way the skill starts, Claude follows that skill's instructions for the task.